**`environments.MemorySyncDeletionsEnabled`, the Go zero value**

`environments.MemorySyncDeletionsEnabled` is the Go SDK form of `"enabled"`, the default delete-propagation mode of `EnvironmentWorker` in self-hosted Claude Managed Agents (beta). In this mode a file that disappears from the sandbox's memory directory is not removed from the memory store immediately. The worker waits until a later sync confirms that the file is still gone, and then deletes it. Because the constant is the zero value of the `MemorySyncDeletions` field, options that omit the field propagate deletes:

```go
// MemorySyncDeletions is unset, so deletes reach the store
environments.EnvironmentWorkerOptions{Workdir: "/workspace"}
```